**Q: As I remember it, an Agent SDK app only gets a non-zero exit when Claude Code refuses to resume into a worktree. Do I still have no way to read the reason?**

That was the behavior before Claude Code v2.1.260, when a worktree-resume refusal produced no `result` message. From that version on, with `--output-format stream-json`, the refusal also arrives on stdout as a `result` message. Its subtype is `error_during_execution`, and its `errors` array carries the same text as the `Error:` message Claude Code prints. An Agent SDK application therefore receives the reason Claude Code wouldn't return the session to its git worktree, rather than only a non-zero exit.